Ravi teaches an evening coding class and is preparing a session on search by meaning. He wants to tell his students what to arrange at home so that nobody loses the first half hour to setup.

His instructions for the Pinecone plugin for Claude Code come down to one requirement. The plugin needs a Pinecone API key, the credential for a Pinecone account, stored in an environment variable with this exact name:

```
PINECONE_API_KEY
```

The order matters: the variable must be set before Claude Code is started. Students who have no Pinecone account can sign up for a free one at pinecone.io. Ravi's handout therefore lists three steps in sequence: create the free account at pinecone.io, set the API key as PINECONE_API_KEY, and only then start Claude Code.